**I've been reviewing scanning tools and recall that DeepSource's Autofix Bot checks dependencies as well as the code I write myself. Do I have that right, and how does it do the scanning?**

Yes, dependencies are covered. According to its Claude marketplace listing, the Autofix Bot plugin from DeepSource Corp scans both a user's code and its dependencies for CVEs, which are publicly catalogued security vulnerabilities. The listing says it does this by combining 5,000+ static analyzers, meaning tools that examine code without running it. Its exact wording is: "Combines 5,000+ static analyzers to scan your code and dependencies for CVEs." The 5,000+ figure is the listing's own claim about the plugin.